Even coverage across a testing period is the goal that points a SOX control tester toward picking items at a fixed interval, provided the population is in sequence. The approach is simple to execute, but it carries one stated risk: a population with periodic patterns could bias the results. In Anthropic's knowledge-work-plugins repository, the finance plugin's audit-support skill describes this trade-off under the name systematic selection.